**Q: I'm new to valuation. How does Anthropic's DCF skill for Claude turn a future year's cash flow into today's dollars? A worked number would help.**

The dcf-model skill in the anthropics/financial-services repository multiplies each projection year's unlevered free cash flow (FCF) by that year's discount factor to get its present value (PV). The discount factor depends on WACC, the weighted average cost of capital, and on the period, which is 0.5 for Year 1 because cash flows are assumed to occur mid-year. The skill's illustrative example is:

```
PV of FCF = Unlevered FCF × Discount Factor

Example (Year 1):
FCF = $1,000
WACC = 10%
Period = 0.5
Discount Factor = 1 / (1.10)^0.5 = 0.9535
PV = $1,000 × 0.9535 = $954
```

In that example, $1,000 of Year 1 cash flow is worth about $954 today.